**What does the `_wo` suffix mean on vault credential arguments?**

*I keep seeing `token_wo` and `secret_value_wo` on `anthropic_beta_vault_credential` and have no idea what makes them different from normal arguments.*

It marks them as write-only. In the Anthropic Terraform provider (beta), the secret arguments of a vault credential are sent to the API, but Terraform never stores them in state or in plans. Ordinary arguments are saved to state in plain text, even when marked sensitive.

Declare any variable that supplies one of these arguments with `ephemeral = true`:

```hcl
variable "service_secret" {
  ephemeral = true
}
```

Because Terraform can't detect a change to a write-only value, each one has a companion such as `token_wo_version`, which you change to send a new value.